**I always map `jj` to Escape. I've been trying to add that to Claude Code's keybindings file for Vim mode and it has no effect. What's the right syntax?**

The syntax isn't the problem; the location is. The keybindings file changes which keys Claude Code responds to for its own shortcuts, but Vim motions can't be remapped there. Claude Code's Vim mode, the Vim-style editor for the prompt input, has a separate setting for what you want: `vimInsertModeRemaps`. Set it in your user settings to map a two-key INSERT-mode sequence, such as `jj`, to Escape.